**Catching a failed keyless login in two languages**

Two services at a ticket-resale marketplace call the Claude API without stored keys: a Java pricing backend and a PHP storefront. The team wants both to log sign-in failures with as much detail as possible.

Both use Workload Identity Federation, where the Anthropic SDK exchanges an identity provider's JWT for a short-lived token. The SDKs report a failed exchange as `WorkloadIdentityError`, with these language-specific types:

| Language | Type |
| --- | --- |
| Ruby | `Anthropic::Credentials::WorkloadIdentityError` |
| Go | `error` |
| Java | `UnexpectedStatusCodeException` |
| C# | `WorkloadIdentityException` |
| PHP | `OAuthException` |

Each one gives the HTTP status and the error details from the response body. The Java backend can also record the request ID, which the SDKs supply on the error, in the exception's response headers, or in the error's message. C# and PHP are the exceptions, so the storefront's log gets no request ID from the SDK.